**Why is `desktopHome` in my MDM profile being ignored?**

*I put `desktopHome` set to `off` in our MDM profile, but users still have the Claude tab. We also run a bootstrap server, though its response doesn't mention that key, so the profile should win.*

The profile doesn't win in that setup. Once Claude Desktop on third-party platforms (3P) gets a bootstrap response, it ignores `desktopHome` in your MDM profile, even if the response leaves the key out. Current versions read an unset `desktopHome` as `standard`, which turns on Unified Claude, the single **Claude** tab for chats and tasks. Set `desktopHome` in the bootstrap response itself, using `off` to turn the Claude tab off or `standard` to keep Unified Claude on.